**Q: Where should self-hosted worker calls and vault credential updates run once they're out of a Managed Agents `limited` sandbox?**

Run the self-hosted worker on your own infrastructure. Calls that save vault credentials belong on your own machine, CI or servers.

One pattern deserves extra care in Claude Managed Agents (beta): from the sandbox, do not archive or delete a vault or a vault credential in order to replace it. The replacement takes two calls, and they can end differently. If the archive or delete succeeds, the old vault credential can't be used again. That stays true even when the second call, the one that saves the replacement, fails, which leaves you with an unusable old credential and no saved new one.